Tag keys in the Claude Enterprise project tags beta are reporting categories, and a claude.ai project can use several of them, but it holds just one value per key. Market analysis can be `cost_code` `CC-4410` and `team` `research`, while Contract review is `cost_code` `CC-4410` and `team` `legal`. A report grouped by `cost_code` puts both into a single `CC-4410` total. Hiring plans, with `CC-2075`, gets its own total.